# CA checks to make before replacing an MCP tunnel install

Two questions about certificate authorities (CAs) come up before a Claude Enterprise MCP tunnel switches its certificate option. The switch itself is done by setting up a second install with the new option in place of the running, or first, install.

## Is a CA replacement still open?

If so, finish it. The certificate option change starts only afterward.

## Do the tunnel's CAs require an early removal?

Normally the first install is removed near the end of the change. Removing it before the second install is set up is correct only when every row of this table is answered yes.

| Check | Required answer |
|---|---|
| Does the second install need a CA that the tunnel doesn't have yet? | Yes |
| Is the tunnel's second CA used by another install? | Yes |
| Is the first install's CA free of other installs, added hosts aside? | Yes |

A single no means that you skip the early removal. For example, if the CA that the second install needs is already on the tunnel, the first install stays until the second has passed the setup page's tool call test.

## When all three answers are yes

1. Remove any added hosts that belong to the first install.
2. Remove the first install, with its own name and directory.
3. During that removal, an Owner (Owner or Primary Owner) revokes its CA if nothing else uses it.

The hosts taken out in step 1 come back later. Once the second install has passed its tool call test, add them again and use the second install as their first host. A host that you removed to stay within three tunnel clients (pods and hosts) returns in the same way.